`MediaDownloadFailedErrorDetails` and `MediaProcessingFailedErrorDetails` are error details objects in the Claude Messages API. The first has `error_code: "media_download_failed"` and the second has `error_code: "media_processing_failed"`. Each also carries `paths`, an array of strings that gives the position of every image or document block that failed with that code. The positions appear in the order the blocks were sent, and nested blocks are included.

```json
{
  "error_code": "media_download_failed",
  "paths": ["messages.0.content.1"]
}
```

A block inside a `tool_result` block gets a longer path, such as `messages.0.content.1.content.0`.